`evaluate_single_task` runs one task through the agent loop in the Claude Cookbook "Tool evaluation" notebook (September 10, 2025, Python, `claude-sonnet-4-6`) and returns a dictionary of results. In it, `tool_metrics` holds the per-tool call counts and durations, and `response`, `summary` and `feedback` are the sections extracted from the agent's output:

```python
return {
    "prompt": task["prompt"],
    "expected": task["response"],
    "actual": response,
    "score": int(response == task["response"]),
    "total_duration": duration_seconds,
    "tool_calls": tool_metrics,
    "num_tool_calls": sum(len(metrics["durations"]) for metrics in tool_metrics.values()),
    "summary": summary,
    "feedback": feedback,
}
```